While building a recipe search that feeds passages to Claude, Daniel noticed that the number lists representing his text all came back with a length of 1.0. He had been about to write his own scaling function and wondered whether it was needed.

What he saw is normalization. In a retrieval-augmented generation (RAG) pipeline, embeddings (the numerical representations of text chunks) are normalized before they are stored, which means each vector is scaled to a magnitude of 1.0. The embedding API typically handles this automatically, though it's important to know that it happens. Claude Academy's two-number example shows the effect:

```
[0.97, 0.34] -> [0.944, 0.331]
[0.30, 0.97] -> [0.295, 0.955]
```

Plotted on a unit circle, both normalized points lie exactly on the circle's edge. Because the handling is typical and not guaranteed, Daniel's check of the magnitudes was a sound way to decide.